**Why a custom Claude Code command can disappear**

If a skill or command that you wrote for Claude Code stops loading and a message mentions your `/ship` or `/steward`, look at what you named it. The two built-in commands that open and follow up on pull requests, `/ship` and `/steward`, claim certain names for themselves. Your own skill or command runs into this clash when it's called something on that reserved list, such as `steward`, `ship`, or `ship-local`.